Late in the day, Mei launches the MCP Inspector to test the MCP server she built for a gym's class schedule. No tool result comes back. All she sees is "Connection closed", and she starts combing through her tool code for a crash.

She should check something simpler first. The MCP Inspector starts a local MCP server itself, using the command that the developer gives it. A typo in that command produces exactly this symptom: no result, only "Connection closed". The cause is then in the command, so Mei compares what she typed with the correct form for a Python server, which is `python` followed by the path to the server's file:

```bash
npx @modelcontextprotocol/inspector python path/to/server.py
```